A security lead at a small software company runs her company's trust program in Vanta and wants to reach it through a plugin. She also wonders whether a junior colleague would get the same set of tools that she does.

The Vanta connector plugin, listed in the Claude marketplace on claude.com, is the listing that fits. Its description says that it lets users read from and manage their trust management program within Vanta, so it covers both looking things up and managing the program.

On her second question, the tool set is not fixed. The available tools depend on two things: the features that the connected organization has enabled, and the permissions of the user. A colleague with different Vanta permissions may therefore have different tools available, and so may someone at another organization with other features turned on.